Someone who wants to book or move meetings, keep CRM records clean, and review and tune AI voice agents from Claude can do these jobs with the Zeeg plugin. The plugin appears in the Claude marketplace and works on the user's own Zeeg scheduling, Zeeg CRM and Zeeg AI phone agents.